When several Claude Desktop users share a single key printed by a credential helper, reporting that key's limits would mislead them, since every one of them would take the limits for personal ones. An LLM gateway avoids this by responding to the app's usage request, `GET /api/oauth/usage`, with status `404`. The same status serves any gateway that wants Claude Desktop to display no limits.